The Descript plugin for Claude handles captioning and translation. Its Claude marketplace listing says it can add captions to any video and translate subtitles into more than 60 languages. Descript is a video and podcast editor that the user directs from Claude, and these two abilities are grouped in its feature list under "Caption and translate."